**Q: Are Claude's custom Android widgets outside my plan's usage? Mine says "Daily limit reached" and I figured widgets were unmetered.**

They're metered. Making a custom widget in Claude for Android counts toward your plan's usage limits, changing one counts, and so does each answer a widget gets from Claude.

"Daily limit reached" refers to a cap on the widget itself: each widget can ask Claude 30 times a day on each device, and it shows that message once it has used all 30. The count is per widget and per device. Custom home screen widgets are in beta on the Pro, Max, and Ultra plans.